Gains in visual craft and in basic formatting showed up in Bain & Company's internal evaluations of Claude for PowerPoint, Anthropic's PowerPoint add-in. Bain's consultants also reported a notable improvement in how the add-in understood layout, and slides closer to production-ready. This account, published in Anthropic's announcement of December 16, 2026, comes from Bain's Manager, TSG Product Management, Abhirath Sharma.